Sessions that were running in a Slack channel can stop after an admin script edits the channel's Claude Tag settings, and they might still be ending when the script receives its response, because the shutdown happens in the background. The write with this side effect is a change to the channel's `guest_policy`, which decides how Claude acts while a Slack guest is in the channel. It holds even for a change made by Set Up Slack Channel in the Claude Tag API, a beta available only to Claude Enterprise organizations.